A subtitle editing tool crashes now and then with a missing-key error, starting the week its developer added a live reasoning counter. His Python code assembles response blocks from raw Claude API stream events and appends every `thinking_delta` to the open block's text.

The counter uses the beta estimated token count, enabled by the `thinking-token-count-2026-05-13` header, which puts `estimated_tokens` on `thinking_delta` events. Such events can also occur inside a `redacted_thinking` block. The API can return that block when part of the reasoning is redacted for safety. It holds encrypted data, arrives whole in `content_block_start`, and has no text field to append to.

The fix is to check the block's type first:

```python
total += delta.get("estimated_tokens") or 0
if block["type"] == "thinking":
    block["thinking"] += delta["thinking"]
```

The redacted block stays unchanged, and it goes back to the API like any other thinking block.